A lesson request sometimes fits a broad standard and sometimes fits one of the narrower standards beneath it. The `k12-lesson-plan-creation` skill lets relevance to what the user asked decide between parent and child. Claude can compare them within one result from the Learning Commons Knowledge Graph, because `find_standard_statement` returns any children of a standard alongside it, in the standard's `subStandards` array.